A logistics company is building an agent that reroutes delayed shipments. It checks carriers, compares options, books a route and reviews the confirmation. Some steps are trivial and others need real deliberation, and the developer has been drafting rules to guess which ones deserve extra reasoning.

Adaptive thinking hands that decision to Claude, which determines both when to think and how much. Claude 4.6 and later models support it, as does Claude Mythos Preview. The request setting is:

```text
thinking: {type: "adaptive"}
```

Thinking is particularly valuable for complex reasoning across several steps and for reflecting on what a tool has just returned, and the rerouting agent does both. Adaptive thinking is the recommended choice for agentic work of this kind, including multistep tool use, complex coding, and agent loops that run over a long horizon.